**Separate messages for the PDF and my question, or just one?**

*Python SDK. Not sure how to lay out `messages` when there's a file involved.*

Use one user message whose `content` is a list of two blocks. The `document` block carrying the PDF goes first and the `text` block with your question follows, matching the best practice for Claude's PDF support of placing PDFs before text. In this example, `pdf_data` is the base64-encoded PDF string:

```python
import anthropic

client = anthropic.Anthropic()
message = client.messages.create(
    model="claude-opus-5-6",
    max_tokens=1024,
    messages=[
        {
            "role": "user",
            "content": [
                {
                    "type": "document",
                    "source": {
                        "type": "base64",
                        "media_type": "application/pdf",
                        "data": pdf_data,
                    },
                },
                {"type": "text", "text": "Summarize the recommendations."},
            ],
        }
    ],
)
```